An entry with `"type": "thinking_dropped"` tells you that the Claude Messages API removed one thinking block from your request. It appears in the response's `input_transformations` array, which requires the beta header `thinking-binding-controls-2026-08-01`.

```json
{"type": "thinking_dropped", "path": "messages.7.content.0", "reason": "prefix_binding_mismatch"}
```

The `path` value indexes the `messages` array exactly as you sent it, so this example points to content item 0 of message 7 in your request body. The `reason` value says which check the block failed. A dropped block is not billed, no matter which reason is given.